Invalid input sent to a Zoom Video SDK token backend should come back as a structured error payload with a 4xx status. Tokens that the backend does issue need a TTL, or lifetime, that is short and complies with policy. Both conditions are required backend assertions in the Video SDK Token Contract Test Spec, which the Zoom plugin in Anthropic's knowledge-work-plugins repository provides for Android, iOS, macOS and Unity clients.